To get a Privacy Impact Assessment (PIA) for a new product, feature or processing activity, a user of the Privacy Legal plugin on the Claude marketplace can say something like "write a PIA". The resulting assessment comes in house format, because it uses the structure the plugin learned from that user's seed PIA. The component that produces it is named pia-generation.